A Claude Enterprise admin sometimes needs to clear an installation setting from a Plugin that the organization owns, whether the setting applies organization-wide or only to one RBAC Group. The Plugins API handles both cases with one request, `DELETE /v1/organizations/plugins/{plugin_id}/installation_settings/{target}`, which is named Remove Plugin Installation Setting. Each request clears the setting of just one target. The operation applies to organization-owned Plugins, and pointing it at a member-owned Plugin produces a 404.